**`GET /v1/organizations/plugins/{plugin_id}/shares`**

`GET /v1/organizations/plugins/{plugin_id}/shares` lists the shares of a member-owned plugin in the Claude Enterprise Plugins API. A share grants use of the plugin to every member, to a group, or to named members. The owner creates shares in claude.ai, and the API can only read them. A listed share is not proof of access: when the organization has turned off that kind of sharing in its claude.ai settings, the share still appears but gives no one access while the setting is off. The list does not show whether it is off.